**What does `pause_turn` mean? My web search request came back unfinished.**

In the Claude Messages API, `stop_reason: "pause_turn"` means the server-side sampling loop hit its iteration limit. That loop is what the API runs on its own side when Claude uses server tools, such as web search. By default, each request gets 10 iterations, and if Claude is still working when they run out, the API returns what it has so far and marks the turn as paused. The request didn't fail. You let Claude finish by sending the response's content back as an `assistant` message in a new request with the same `tools`.